**Q: We just enabled the Microsoft 365 connector for our agency. Can Claude start sending emails as our staff right away?**

No. In Claude for Government, the Microsoft 365 connector for Claude Desktop stays read-only until an administrator selects at least one write permission under **Access** on the **Microsoft 365** card of the Config page. Write permissions let Claude act on a member's behalf, for example by sending mail, creating calendar events, or replacing files. Whatever you select must also be added and approved on the Microsoft Entra app registration.

Three actions need one more step. Creating sharing links, publishing pages, and editing SharePoint lists require both the write permission and the matching choice under **Optional tools** on the same card.